A global API object was one candidate for letting a UI communicate with its host application in MCP Apps, the Model Context Protocol (MCP) extension for interactive interfaces. SEP-1865, created on 2025-11-21, rejected it for two reasons: it requires host-specific injection, and it doesn't work with external iframe sources. The proposal used MCP's JSON-RPC for this communication instead. It left room for syntactic sugar, which may still be added on the server/UI side. SEP-1865 is Final and reflects the design as accepted, not subsequent changes.